Porting an add-on audit tool from Python to Java, a developer at a parcel-locker company has two questions. What is the entry point called in Java, and why did the Python version print far more than 20 rows?

The tool uses the Plugins API for Claude Enterprise organizations:

```python
client = anthropic.Anthropic()

plugins = client.organization.plugins.list(owner_type="organization", limit=20)

for plugin in plugins:
    print(f"{plugin.id}: {plugin.name}")
```

The Python SDK exposes these endpoints under `client.organization`. Java and Rust spell it `client.organization()`, C# and Go use `client.Organization`, and PHP uses `$client->organization`. In the `ant` CLI, the commands sit under `ant organization`.

The extra rows come from automatic pagination. Where the SDK or CLI fetches more pages for the caller, `limit` sets the size of each page and does not cap the total. The same holds for `.limit()` in Java and Rust and `Limit` in C# and Go.